**Worked example: merging orders and shipping**

The support-desk example in single-agent-loop-kit has a router that delegates to specialist subagents, among them orders and shipping. The single loop plan of its "as-tool" run, audited 2026-10-09, shows what follows from merging the two.

**The coupling.** Shipping never runs without orders and cannot begin until it has the orders result. Orders, for its part, does nothing in that chain except pass along a tracking id, and shipping reads under a thousand tokens per call. The plan therefore gave orders `merge:shipping` and shipping `merge:orders`.

**The conflicting rules.** The router prompt holds two rules from two teams. The orders team's line says "always call orders before shipping", and the shipping team's line says "route to shipping first" for delivery timing. The second cannot be followed as written, because shipping refuses to work without a tracking id. The merge removes both rules.

**The talk about other agents.** `orders.md` says "Do not speculate about delivery dates. That is the shipping team's job.", and `shipping.md` says the orders specialist has to be called first. Such instructions go away with the agents. The "You are the X specialist" openers in both prompts are dropped, since the main prompt owns the voice.

**The glue.** Glue is the plan's word for routers, classifiers, planners and context passing. Ordering rules that exist only to pass context between agents belong to it. As subagents fold, the plan also expects these to go: the `delegate` tool with its agent enum and dispatch, the router's brief for each specialist and its summary stitching, per-agent tool ownership (`TOOLS_BY_AGENT` and the `declared` check), and `run_subagent` once nothing but diagnostics calls it.